`ip-clause-review`, a skill in the `ip-legal` plugin of Anthropic's claude-for-legal repository, looks for present-tense wording in an IP assignment. Its examples are "hereby assigns" and "hereby irrevocably assigns and agrees to assign". According to the skill, a bare "agrees to assign" is a promise to assign rather than an assignment, and it can require a second document to perfect.